Tokens from a user's tenth refresh and tokens from the original sign-in, where the user approved offline access so the app could keep its access, all belong to the same record in the beta for signing in with Claude. That record is the sign-in connection. For an app requesting nothing beyond sign-in scopes, no organization owns it: the owner is the user, and no user can hold two such connections with the same app.